Mei-Ling runs the network at a manufacturing firm that issued its own internal certificates years ago. After developers update Claude Code, their secure connections are refused, although the certificates are still installed as trusted.

A breaking change in Claude Code 2.1.347 made TLS, the protocol behind secure connections, stricter. It now refuses trusted root and intermediate certificates in two cases: when they aren't marked as a certificate authority, and when they are limited to another use. Being trusted is no longer enough for such a certificate.

The remedy has two parts: reissue the certificates and remove the old copies. Mei-Ling checks both the firm's root and its intermediates for the two problems, reissues the ones that fail, and clears the earlier versions off the developers' machines.